**`Failed to write the <message> to <name>'s inbox — nothing was sent`**

This Claude Code error covers structured agent team protocol messages that couldn't be written to a recipient's mailbox file, and it names the message that went undelivered. Four messages use this form: a plan approval, a plan rejection, a shutdown request, and a shutdown rejection. The plan approval here is the lead's decision approving a teammate's plan. A teammate's plan submission is a separate message, the `plan approval request`, which has its own error text.